**What's the difference between "set" and "changed" in `otlp_endpoint_change`, and why is it sometimes null?**

This field belongs to the `org_office_agents_otlp_settings_updated` activity in the Compliance API feed (`GET /v1/compliance/activities`), which covers updates to the Office agents OpenTelemetry export settings. The difference depends on whether an endpoint was already saved:

- `"set"`: an endpoint was saved and none existed before.
- `"changed"`: an existing endpoint was replaced with a different value.
- `"cleared"`: the saved endpoint was removed.
- `"unspecified"`: a further allowed value that your code should accept.

A null means the update didn't modify the endpoint. In every case the record leaves out the endpoint value itself.